**Troubleshooting: requests fail after a CA is revoked on a Claude Enterprise MCP tunnel**

**Symptom.** While you check an MCP tunnel in Claude Enterprise as part of a compromise response, requests through an install fail, and the tunnel's page shows that your certificate authority (CA) was revoked.

**Cause.** Revocation takes effect immediately for every install that still uses the CA. The failures last until an Owner adds that CA again or you replace it. Hosts added to the tunnel are affected along with the first host, because an added host uses its first host's CA.

**What not to do.** Adding the CA back is forbidden whenever its private key could be exposed. An intruder who holds the connect token and a certificate's private key from your tunnel stack can run a proxy that Anthropic trusts and read your requests.

**First rule out an unknown item.** The Owner follows the first case that applies, and an unknown certificate or token comes before a revoked CA. If the page shows one that no cluster or host uses and no Owner recognizes, respond to a compromised MCP tunnel.

**Fix.** When the finding is that your own CA was revoked, expect calls to keep failing until the CA is replaced, and work in this order:

1. Determine whether a connect token leaked. If one did, have new connect tokens deployed before touching the CA.
2. Ask the engineer who runs the stack to follow the procedure "If the CA was revoked."
3. Return to the step of the response that sent you to the check.